**Q: I ran `ant auth login`. Do I now copy the token out and pass it to the Claude SDK client constructor?**

No copying is needed. Signing in with the `ant` CLI leaves an access token on your computer, and both the Claude SDKs and the CLI itself locate that token without help.

Create the SDK client with no arguments and it authenticates using your sign-in. Java differs slightly: there you create the client with `fromEnv()`.

One thing can override this. When the `ANTHROPIC_API_KEY` environment variable is set, the SDK and CLI use that key and don't look for a CLI sign-in at all. A credential passed to the SDK in code takes priority even over that variable. If requests seem to ignore your sign-in, check those two places.